The address mcp.doubleverify.com is where the connector called Dv connects. Three skills come packaged with that connector: one for DoubleVerify (DV) Pinnacle data access (dv-reporting), one for choosing the program used in the current chat (dv-program-context), and one for logging feedback that a user volunteers (dv-feedback). The connector and the three skills are what is included in the DoubleVerify plugin, which the Claude marketplace lists as Beta.